Sketching boxes for "fetch", "convert" and "save" on a whiteboard, a developer at an electric scooter startup asks where Anthropic's security records get reshaped into the standard format the team already uses, and who does it.

The format is the Open Cybersecurity Schema Framework (OCSF), an open schema for security events. Anthropic provides a mapping from each Security posture activity in the Compliance API to its OCSF class and attributes. You apply it in your own pipeline, after you read the activities and before you store them, so the convert box sits between the other two and the team builds it.

The mapping uses OCSF 1.6.0, and each event records this with the constant `1.6.0` in `metadata.version`. If the team validates against another OCSF version, it needs to check the mapped attributes against that version.